Reviewing a pull request that adds an automated triage agent, Zofia, a staff engineer at a retail company, wants to know which files define it and where its instructions are written.

In the Sentry triage quickstart for Claude Managed Agents, `agents/setup.sh` first records the two non-secret slugs, for the Sentry organization and project, in the ignored file `sentry-config.json`. It then runs `ant apply` on three files:

```
agents/sentry-triage.md
environments/sentry-triage.yaml
vaults/sentry-triage.yaml
```

The first is the agent: its frontmatter is the configuration and its prose is the system prompt, so that is where Zofia reads the instructions. The other two define the environment and the vault. `ant apply` never touches a secret, which is why `setup.sh` afterward runs `oauth_setup.py` to create the Sentry credential through a browser authorization.